`--mode aws_review` is the option that a platform on Amazon Bedrock, a company serving Claude to its own end customers, passes to set its account's retention mode:

```bash
aws bedrock put-account-data-retention --mode aws_review --region us-east-1
```

Running this AWS CLI command lets the platform serve Claude Fable models or Claude Opus 5.6 to end customers who don't use Enterprise Frontier Safeguards (EFS). One run covers the Region given in `--region`, so the platform repeats it for each Region that it uses.